**Expanding one section of a Claude flowchart**

Claude can expand a specific section of a flowchart while the other sections stay at their current level of detail. The follow-up prompt lists the steps to add and asks Claude to leave the rest alone, as in this example:

"The implementation phase has a lot more steps than shown. Can you expand that section to include: technical discovery call, sandbox setup, data mapping session, initial configuration, testing phase, and training? Keep the other sections at their current level of detail."